**Q: Timestamps and generated ids will never match between the old and new system. How does `modernize-transform` cope, and who signs off on a real difference?**

The code-modernization plugin's `modernize-transform` command handles these two situations separately. Fields that legitimately vary, such as timestamps and generated ids, can be masked, meaning hidden from the comparison of legacy and new outputs. Claude is told to mask only such fields and to say what each mask hides. A difference that is accepted is recorded, with a reason, in the `approvedDifference` of its case. Cases are the output pairs listed in `analysis/$system/equivalence/cases.json`, where `$system` names the legacy system. Only a person accepts such a difference.